"Stream looks hung" is an entry in the troubleshooting list of the launch-your-agent skill for Claude Managed Agents. It offers two explanations. Either curl's `-N` flag was forgotten, or the run is simply long, since the skill regards 8–10 minutes as normal. The advice it gives is to poll `.status` instead of relying on the stream.